A team building with the Claude API may keep one workspace per team or environment in its Claude Console organization, along with many members and the Developer API keys that call Claude. When the team wants a program to manage those members, those workspaces and those keys, the tool for the job is the Admin API. The program needs a management credential before it starts, obtained as an Admin API key or token.